**C#, Go, Java and PHP tool runners and compaction**

The C#, Go, Java and PHP SDKs for the Claude API each include a tool runner. None of the four supports `compaction_control`, the setting for client-side compaction, in which the SDK swaps a long message history for a summary generated by Claude. These tool runners work with server-side compaction at a token threshold instead. A request opts in by including the `compact_20260112` edit in its `context_management` parameter.